**The description field of a memory store**

`description` is set when you create a Claude Managed Agents memory store (public beta), and Claude sees it: the text is rendered into the agent's system prompt whenever the store is attached to a session. Use it to tell Claude what the store is for. This Python example describes a store for one shopper:

```python
store = client.beta.memory_stores.create(
    name="Shopper Preferences",
    description=(
        "Personal shopping preferences for a single customer: "
        "sizes, style, budget, favorite brands, and materials to avoid."
    ),
)
```